**Is tuning token spend compatible with zero data retention?**

Yes, with one qualification. The Claude Platform control for how many tokens a response consumes qualifies for zero data retention, although Covered Models are subject to restrictions. Its eligibility also extends to HIPAA readiness. Availability is limited to select Claude models, among them Claude Opus 5.6 and Claude Haiku 5.5. The control in question is the effort parameter.